**Is effort advice the same for every Claude model?**

*I tuned effort once and figured that thinking transfers. Do I really need to reread anything per model?*

Yes, because effort appears as a model-specific topic in nearly every Claude prompting guide. The guides frame it as follows:

- **Effort calibration:** Claude Fable 5.2, Claude Sonnet 5.5 and Claude Opus 5.5.
- **Effort levels:** Claude Fable 5.1, Claude Fable 5 and Claude Haiku 5.5.
- **Effort:** Claude Sonnet 5.6 and Claude Opus 5.6.
- **Effort and thinking-depth calibration:** Claude Sonnet 5 and Claude Opus 4.8.

The Claude Opus 5 guide is the one whose listed topics don't include effort. Treat any technique that names a model as measured on that model, and test it against your own evaluations before reusing it elsewhere.